A solutions architect is consolidating a retailer's support agents and reaches one that another company runs. She asks whether a single-loop design means that one has to be absorbed too.

The support-desk example plan in Anthropic's single-agent-loop-kit repository, from an audit dated 2026-10-08, left such an agent alone. It gave the `claims` subagent the verdict `keep`, with high confidence, and listed it under "Left as it is, and why".

In the sample scenario, an outside insurer named Harbor Mutual runs the claims agent and owns its prompt. The contract requires the claim transcript to be the customer's own conversation with the insurer's agent, and that conversation is multi-turn. The plan therefore kept the handoff: `handoff_to_claims` and `ClaimsSession` stay, while routing pieces such as the `delegate` tool go away as the other subagents fold into the main agent.